Tools that change anything should stay unexecuted until a streamed Claude response has reported its stop reason, which comes only at the end of the stream. An app that runs such a tool the moment the call appears may act on a response that is then declined. A safety classifier can still stop the response after the tool call has streamed, ending it as a streaming refusal.